**What is `package_managers_and_custom`? I see it as a networking mode in some of our older environment audit records but not in recent ones.**

It is an earlier form of `limited`. In the Compliance API activity feed (`GET /v1/compliance/activities`), the config of an Anthropic-hosted environment (type `anthropic_cloud`) reports its networking mode in `networking_type`. The field takes one of five values: `"limited"`, `"unrestricted"`, `"unspecified"`, `"custom_only"` or `"package_managers_and_custom"`.

Older records may show `"package_managers_and_custom"` or `"custom_only"`, both of which preceded `limited`. A report that counts limited-network environments across old and new records should therefore match all three values; matching only `"limited"` would miss the older entries.